`~~project tracker` refers, in the files of the legal plugin in Anthropic's knowledge-work-plugins repository, to whichever project tracking tool the user connects. The included MCP server for the category is Atlassian (Jira/Confluence). Two further products, Linear and Asana, are listed in the plugin's CONNECTORS.md as other options for the same category.